**The `scripts/` directory of the plugin-settings skill**

`scripts/` is where the plugin-settings skill keeps its utility scripts, two development tools for working with the `.claude/plugin-name.local.md` settings files of Claude Code plugins. `validate-settings.sh` validates the structure of a settings file. `parse-frontmatter.sh` extracts fields from the frontmatter, the YAML block between the `---` markers. The skill ships in the plugin-dev toolkit in the anthropics/claude-plugins-official repository.